A museum's exhibits team caches a small record each time a Claude setup is linked to a Slack channel. Months later, a cleanup job loads those cached records and has no way to tell which setup each one belongs to.

The cached records are Bundle targets from the Claude Tag API, a beta API for Claude Enterprise organizations only. A Bundle target, of type `beta_claude_tag_bundle_target` on `beta/organization/claude_tag/bundles/targets`, records one Bundle attached to one Slack channel or one Slack workspace. It doesn't include the ID of its Bundle. Requests for a target, however, need both the target ID and the Bundle ID.

The fix belongs in the cache: when the team saves a target, it should save the Bundle's ID beside the target ID, so the cleanup job has both values for each later request.